Telling a missing local session (one run on a user's machine) from unavailable local session endpoints in the Claude Compliance API requires reading the error message. `Local sessions are not available.` signals the endpoint-wide case, and `Local session not found.` signals the single-session case. Status and type cannot settle it, because each response is a 404 carrying `not_found_error`.